Customers of a travel-itinerary app report that some requests failed last night. The on-call developer, whose app runs on Claude Platform on AWS, wants to see which calls went wrong, on which model, and how large they were.

The **Logs** page in the Claude Console covers this. It lists metadata per request, such as time, model, workspace, token counts, and status, so she can line up failures with the customers' reports. The page requires the Admin role, so she selects **Admin** when signing in from the AWS Console; the Developer role doesn't grant it.

One limit shapes her investigation: prompts and responses are not part of log entries. She can learn when a request ran and what status it ended with, but the itinerary text a traveler submitted, and Claude's reply, won't be there.